# Which Claude data export applies to you?

Claude offers different export routes depending on plan and role. Find the description that matches your situation.

**You use Claude on a Free, Pro, Max, or Ultra plan.** Use the personal Claude data export. The organization data export is limited to Primary Owners of Team and Enterprise plans.

**You are the Primary Owner of a Team or Enterprise plan.** Your route is the organization data export, which covers the whole organization. The personal "Export data" button is not shown to Primary Owners, and turning on member exports does not make it appear for them.

**You are an Owner but not the Primary Owner.** The organization-wide export is not available to you. You can, however, let people retrieve their own chats. Both Owners and Primary Owners can turn on "Allow members to export their own data" in the "Data management" section, and no export of the whole organization is needed.

**You are a member of an organization.** Your option depends on that setting. Once it is on, open Settings > Privacy in Claude on the web or in Claude Desktop and export from there. Claude for iOS and Claude for Android do not offer exports. What you receive covers your own chats plus links to the artifacts you own, without the contents of files you uploaded.

| Goal | Route |
|---|---|
| Whole organization | Primary Owner runs the organization export |
| One member's chats | Member exports from Settings > Privacy, if allowed |
| Individual plan account | Personal Claude data export |